# Questions and answers: the Claude Code `managed-settings.json` file

**What is this file?**
It is the file-based way to deliver managed settings, the policy an organization sets for Claude Code on developer machines.

**Where does it go?**

- Windows: `C:\Program Files\ClaudeCode\managed-settings.json`
- Linux and WSL: `/etc/claude-code/managed-settings.json`
- macOS: `/Library/Application Support/ClaudeCode/managed-settings.json`

**Does the Windows copy govern Claude Code inside WSL on the same PC?**
Not by default. In WSL, Claude Code looks only at the Linux path `/etc/claude-code`. An administrator can change that by setting `wslInheritsWindowsSettings: true` in one of the two admin-only Windows sources: the HKLM registry policy or the file under `C:\Program Files\ClaudeCode`. The Windows policy then extends to WSL on that machine.

**Can a developer override a managed value in user or project settings?**
Managed values win over user and project settings, whichever delivery mechanism carries them. A few security-sensitive exceptions exist.

**Can a developer add permission entries?**
Yes. `permissions.allow` and `permissions.deny` are array settings, and arrays like these merge entries from lower-precedence settings into the managed settings that apply. If the managed deny list has two entries and a project adds a different one, all three are present. The developer has no way to drop the two managed entries.

**Do all settings with several values merge like that?**
No. Three are handled differently: `fallbackModel`, `availableModels`, and `modelPicker`. For these, the managed value replaces whatever the lower layers define.